**Zed keymap wiped down to a single binding**

A Zed `keymap.json` that lost everything except Claude Code's own keybinding, after a message saying the binding was installed, matches the behavior of older Claude Code releases. Those releases failed to parse keymaps containing trailing commas or `//` comments and overwrote the whole file. The `.bak` backup file is what you use to get the previous keymap back. The command responsible was `/terminal-setup`, in versions earlier than v2.1.247.